A compiler-tooling vendor ran everything at `xhigh` on Claude Fable 5.1, and a teammate proposes pasting that value into the new Claude Fable 5.2 config.

Settings inherited from Claude Fable 5.1 should be replaced by an effort sweep: running the vendor's own evals at each level of the effort parameter, which controls token spending. The starting point on Claude Fable 5.2 is `high`, where most of the capability gain is already present. Gains above `high` are uneven and depend on the task.

The sweep results decide any move. `xhigh` is for the hardest long-running coding and agentic work, where a gain has been measured. `medium` or `low` is for tasks where the evals show that quality holds. The same procedure applies to Claude Mythos 5.2.